**My Agent Skill's `description` currently says "Handles PDFs." Is that enough, and how much room do I have if I expand it?**

That wording is vague about the Skill's job and says nothing about when Claude should reach for it. The `description` field in the `SKILL.md` frontmatter has to state both things: what the Skill does and when Claude should use it. You have up to 1,024 characters. The field can't be empty, and XML tags aren't allowed in it. A version that covers both halves:

```markdown
---
name: pdf-processing
description: Extract text and tables from PDF files, fill forms, merge documents. Use when working with PDF files or when the user mentions PDFs, forms, or document extraction.
---
```

The first sentence lists capabilities, and the second names the situations that call for them.